**Refresh command succeeded, browser sign-in done, and Claude Code still says "AWS credentials expired or invalid." Next step?**

Test the identity outside Claude Code. In the same shell, with the same profile, run:

```bash
aws sts get-caller-identity
```

The goal is to confirm that the AWS identity is valid independently of Claude Code. Keep the shell and profile identical so that the check covers the credential Claude Code is using.

This error follows a 401 from Claude Platform on AWS or the Mantle endpoint, meaning the session token expired or was rejected. If the message's hint says credentials are managed by this environment, this check doesn't apply, because the launching app owns the credential. Retry or contact your administrator.